# Decision Guide: Choosing Orchestrator and Subagent Models on Claude Managed Agents

In multiagent orchestration, an orchestrator model hands pieces of work to subagents. The figures below come from Anthropic's internal defect-search benchmark: 130 planted defects in about 22 million tokens of Python source, ten runs per configuration. Each cell gives mean F1 (higher is better; one point is 0.01) and mean cost per run in USD. Orchestrators ran at `high` effort and subagents at their model's default.

| Orchestrator | Claude Sonnet 5.5 subagents | Claude Haiku 5.5 subagents |
| --- | --- | --- |
| Claude Opus 5.5 | 0.831, $139 | 0.677, $47 |
| Claude Fable 5.1 | 0.825, $172 | 0.687, $88 |
| Claude Fable 5.2 (pre-release runs) | 0.833, $165 | 0.716, $85 |
| None: that model alone | 0.760, $103 | 0.577, $25 |

**Decide the subagent first.** The columns differ far more than the orchestrator rows. Haiku 5.5 subagents cut the bill sharply and lost a great deal of score under every orchestrator.

**With Sonnet 5.5 subagents, look at the orchestrator's price.** The three orchestrators finished within a point of each other, and each pairing outscored Sonnet 5.5 working alone. Opus 5.5 was the cheapest of them.

**If you run Opus 5.5 alone today,** the Sonnet 5.5 pairing roughly equaled Opus 5.5 at `medium` (0.827, $200) at 31% lower cost. Against Opus 5.5 at `high` (0.850, $236), it gave up 1.9 points and saved 41%.

**If you run Fable 5.2 alone today,** delegating cost quality at every level. Fable 5.2 over Sonnet 5.5 subagents trailed Fable 5.2 alone by 3.2 points at `low`, 4.3 at `medium`, and 7.5 at `high`, with savings of 54%, 56%, and 71%.